Provisioning has stalled at a film-festival organizer because the developer is waiting for an administrator to send a service account ID. The scheduling assistant's tunnel cannot be created without it, or so the ticket claims.

The ticket can be closed. In MCP tunnels on Claude Platform (research preview), `setup init` authenticates through Workload Identity Federation and derives the service account from the federation rule, so `ANTHROPIC_SERVICE_ACCOUNT_ID` is not required separately. The environment that it does read is short:

| Variable | Note |
| --- | --- |
| `ANTHROPIC_FEDERATION_RULE_ID` | The service account is derived from this rule |
| `ANTHROPIC_ORGANIZATION_ID` | Read on `setup init` |
| `ANTHROPIC_WORKSPACE_ID` | Optional |
| `ANTHROPIC_IDENTITY_TOKEN_FILE` or `ANTHROPIC_IDENTITY_TOKEN` | Exactly one of the two |

Once those are set, the developer runs `docker compose run --rm setup init` with `--api-url` and, outside a Kubernetes pod, `--output`.